# Reading the Numbers in the Banner Health Case Study

Anthropic's case study of Banner Health reports four kinds of figures about the organization and BannerWise, its enterprise AI platform powered by Claude Sonnet 4.5. Each kind counts something different.

**Organizational scale.** Banner ranks among the largest nonprofit health systems in the United States. It runs 400 clinics, 33 acute-care hospitals and a health plan of 1.2 million members. It serves more than 3.5 million people in six states: Arizona, California, Colorado, Nebraska, Nevada and Wyoming. Its workforce exceeds 55,000.

**Availability.** BannerWise is available to 55,000+ employees in Banner's hospitals and medical offices, and it had reached every employee by the end of 2025. This figure counts who has access. The platform's work ranges from communications and content creation to knowledge retrieval and complex document analysis.

**Activity.** The three primary uses are given as shares of usage: 32% for document analysis and summarization, 20% for content creation and 16% for development support with code optimization. A separate count covers only the oncology pilot, which had processed over 1,400 clinical notes since June 2025.

**Survey responses.** These results reflect what users reported in surveys:

| Measure | Result |
|---|---|
| Net Promoter Score | +64 |
| Productivity impact rating | 8.9 out of 10 |
| Recommendation likelihood | 8.7 out of 10 |
| Respondents reporting significant time savings | 85% |

The 85% is a share of survey respondents, not of all employees. Those respondents reported the time savings alongside improvements in work accuracy and workflow efficiency.